A paralegal setting up a legal assistant for her team wonders why it asks what kind of practice she works in before any structured question about the company. She is running `/corporate-legal:cold-start-interview`, the setup skill of the corporate-legal plugin (Corporate Counsel Plugin) in Anthropic's anthropics/claude-for-legal GitHub repository. The skill tells Claude to ask for the practice setting once, early in the interview. Later questions depend on the answer: Part 1, which builds the company profile, and the escalation question in every practice-area module branch according to the setting. Claude is told to record the answer on a `**Practice setting:**` line in the `## Company profile` section of the plugin config, the file at `~/.claude/plugins/config/claude-for-legal/corporate-legal/CLAUDE.md`.